Two usage fields, `usage.output_tokens_details.thinking_tokens` and `usage.iterations`, add detail to a cost profile of a Claude API application. The first reports thinking spend as a direct count. The second breaks out the tokens of a server-side step, compaction being one example, for a request that ran such a step. Neither field is guaranteed to be there: they sharpen the profile only where the response carries them, so an analyst looks for them in the application's logged usage.